A director of engineering at a logistics firm has to open a planning meeting with one sentence on how her team's work is expected to change in 2026. She has a pile of separate predictions and wants the thread that connects them.

Anthropic's 2026 Agentic Coding Trends Report supplies one. It describes eight trends that it expects to define agentic coding, meaning development in which AI agents write code, in 2026, and it says they all converge on a central theme. Software development is shifting from an activity centered on writing code to an activity grounded in orchestrating agents that write code. The report attaches a condition to that shift: it happens while maintaining the human judgment, oversight and collaboration that ensure quality outcomes. Her sentence therefore needs both halves, the move toward orchestration and the continued human role.